When a generation task may run past 128K tokens, a higher ceiling of 300k output tokens exists in beta, on the Message Batches API and for certain models. The Opus models that qualify are Claude Opus 5.5, 5, 4.8, 4.7 and 4.6. The Sonnet models are Claude Sonnet 5.5, 5 and 4.6, and Claude Haiku 5.5 qualifies too. A team using Claude Fable 5 should note that its model is absent from that list. The beta header that enables the larger limit is `output-300k-2026-03-24`.